**New messages on a continue request**

On a message thread (beta) of the Claude Messages API, a continue request carries only messages that the thread does not yet hold. They usually begin with a `user` message, which is either the next turn or the `tool_result` blocks that answer the `tool_use` in the previous response. Never resend a message the thread already has. A continue request that opens with the previous response, the way stateless code would send it, returns an error.